**Q: How do I kick off DataHub's saved evals with the DataHub Skills plugin?**

Ask for them in plain language. The DataHub Skills plugin in the Claude marketplace includes the `datahub-evals` skill, which runs the evals (evaluations) saved in DataHub and reports the answers for judging. Its listing gives trigger phrases that include:

- "run our evals"
- "run the eval suite"
- "run eval urn:li:eval:..."
- "how are our evals doing"

The third phrase refers to an eval by an identifier beginning with `urn:li:eval:`. The last one shows that a question about how the evals are doing also triggers the skill.